The finance coordinator at a wedding-photography marketplace wants to review the subscription behind its caption-writing feature. The developer who built it calls Claude through the company's Google Cloud project and has been hunting for a subscription screen on Anthropic's side.

The feature runs on Claude Models on Google Cloud (Anthropic managed), which is the Claude API operated by Anthropic and reached through a Google Cloud project. Google Cloud takes care of access and billing for this offering. The subscription was bought from the **Claude Models on Google Cloud (Anthropic managed)** listing in Google Cloud Marketplace, and Marketplace is also where the subscription and its billing are managed. The coordinator should go to https://console.cloud.google.com/marketplace. If a billing question remains after looking there, Google Cloud Support at https://cloud.google.com/support handles it.